# Worked example: locking down a runner VM image

An administrator maintains the Linux image for self-hosted Claude Code runners, which run directly on VMs behind the self-hosted Agent Proxy (public beta). The image already holds the egress rule, the nftables file `/etc/claude-runner-egress.nft` that limits the runner's outbound traffic. She has kernel settings to add and direct Anthropic API access to close.

She begins with the `smc` and `rxrpc` kernel modules, which have to be kept from loading, and with Multipath TCP, which has to be off:

```bash
printf 'install smc /bin/false\ninstall rxrpc /bin/false\n' | sudo tee /etc/modprobe.d/claude-runner.conf
echo 'net.mptcp.enabled = 0' | sudo tee /etc/sysctl.d/99-claude-runner-egress.conf
```

The image also turns off the kernel's own DNS lookups. Because all three settings are part of the image, new VMs boot with them. Had she applied them to a VM that was already up, she would need to reboot it before starting the runner. She uses the egress check script to confirm that the settings are in place.

Next comes the systemd unit that starts the runner. She uses the example runner unit and preserves its `RestrictAddressFamilies`, `SystemCall*`, and `TemporaryFileSystem=/run:ro` lines.

Earlier, the runners registered directly with the Anthropic API, so the rule's `direct_api` set, which lists addresses allowed on TCP port 443, looked like this:

```text
set direct_api {
  type ipv4_addr
  flags interval
  elements = { <api-range> }
}
```

Closing direct access takes two actions. She removes the `elements` line from the rule file, and on a VM where the range is still loaded, she empties the set:

```bash
sudo nft flush set inet claude_runner direct_api
```